**Checklist: managing your Claude Academy record across accounts**

Claude Academy uses your Claude account as your identity, so changes to that account can affect your learning record. Review these points first.

- **Look for the "Personal" mark.** Academy applies it to a course you took on a personal Claude account when you are also a member of a Team or Enterprise organization. A course with this mark does not count toward the organization.

- **Decide which courses to move.** A banner on Your learning reports how many courses count elsewhere and offers to move them to your organization. The confirmation names every course, you pick among them, and no move happens before you confirm. Both accounts must share the same email address.

- **Know what a move reveals.** Anyone who can view the organization's reports will see the moved courses with your progress and dates. Quiz scores are never shared.

- **Save badges before closing your Claude account.** Deleting the Claude account deletes its Academy data too, including completion badges, the credentials earned by passing a course's quizzes.

- **Use the narrower option if only Academy should go.** From your avatar in the top right, open Settings and choose "Delete your Academy data". The Claude account survives, while enrollments, progress, activity, quiz attempts, and badges are permanently erased. Badge links you shared earlier will no longer work.

- **Treat Skilljar as separate.** Deleting Academy data has no effect on anything held on Skilljar, where Anthropic's old course site runs.